Skill-creator is Anthropic's tool for authors of Agent Skills, which are sets of detailed instructions that tell Claude how to do something. On March 3, 2026, Anthropic announced enhancements to it in a post titled "Improving skill-creator: Test, measure, and refine Agent Skills." The updated tool helps authors write evals (tests that check Claude does what is expected for a given prompt), run benchmarks, catch regressions and improve skill descriptions. Anthropic also presented it as a way to keep skills working as models evolve.